**Re-upload files after summarizing a conversation**

A user shares a diagram early in a chat, the application swaps the history for a summary, and a later question refers to the diagram. The image is no longer in the conversation, so the application has to upload it again or restate what matters. Documents, fetched URLs, and `container_upload` blocks in the summarized messages disappear the same way. This is a limit of on-demand compaction in the Claude Messages API (beta header `compact-2026-09-04`), where those messages give way to a `compaction` block.